**Q: Was Triple Whale already fully on Claude when Anthropic wrote it up, and where was the company heading next?**

A: The move was still under way. At the time of Anthropic's case study, Triple Whale was actively transitioning from GPT-4 to Claude 3.7 across its systems, including its main MOI chat, which handles thousands of analytics questions daily. The company had initially optimized for ecommerce and retail, and it planned to expand to broader industries while deepening Claude integration throughout its platform. Anthony DelPizzo, Triple Whale's Director of Product Marketing, said: "Our long-term vision is to expand beyond ecommerce and retail, powering more efficient growth for businesses in any vertical."